**Looking behind a large bar on a chart**

A procurement manager reviewing her team's Claude usage sees that one area of work accounts for far more spend than she expected. A total doesn't tell her why, and she wants to see the sessions behind it.

In smart reports, the Claude Enterprise analysis of how a team uses Claude, every chart is interactive. A workstream is one of the groups of work into which Claude sorts the sampled transcripts. Clicking a workstream opens the sessions inside it, ranked by cost. Each session shows a one-paragraph summary, the product used, the date, and the output type. She can use the ranking to find the costly sessions and read what each involved. One exception applies: sessions that Claude identifies as involving restricted topics don't include summaries and are used only for aggregate analysis.